`guest_policy` is one of the five Claude Tag settings that the Anthropic Terraform provider clears when you leave it out of a channel or workspace resource's `settings`. After clearing, the channel or workspace inherits the setting. If the stored policy was `restrict`, removing it can let Claude answer while a Slack guest is in the channel. This applies to Claude Tag management with Terraform, which uses a beta API for Claude Enterprise organizations only.